The Valuation Reviewer managed-agent template in Anthropic's anthropics/financial-services repository is built from the same source as the `valuation-reviewer` Cowork plugin. Its directory, `managed-agent-cookbooks/valuation-reviewer`, is the Managed Agent cookbook for `POST /v1/agents`. This follows the pattern of the whole repository, where every agent ships both as a Cowork plugin that analysts install and as a Claude Managed Agent template that a platform team deploys behind its own workflow engine.